**Q: Hi! I like to keep a tidy record of what we've run. If I archive a few old MCP tunnels, do they vanish from the Claude Console completely, or can I still look them up somewhere?**

You can still see them. On the MCP tunnels page (`platform.claude.com/workspaces/default/resources/mcp-tunnels`), filter the list by **Archived** or **All**, and archived tunnels remain visible. Tunnels are workspace-scoped, so select the workspace that holds them in the sidebar's workspace picker.

Being listed doesn't mean that a tunnel works. An MCP tunnel on Claude Platform, currently in research preview, routes traffic to MCP servers in your private network, and archiving permanently stops it from accepting connections.